On the web and in Claude Desktop, the "Memory" item in the message box's "+" menu turns Claude's memory off for a single chat. The steps are:

1. Start a new chat.
2. Click "+" in the message box.
3. Click "Memory" to turn it off.
4. Send the first message.

Once that message is sent, a crossed-out memory icon shows beside the chat title; chats with memory on have no icon. The order matters, since the setting is fixed as soon as the chat starts. Changing it requires starting a new chat.